A platform team that wants the agent behind the `gl-reconciler` Cowork plugin to run as a Claude Managed Agent, created through `POST /v1/agents`, does not need a separately written version. Anthropic's anthropics/financial-services repository provides a Managed Agent cookbook for that deployment, and the cookbook shares its source with the plugin. That cookbook is the GL Reconciler managed-agent template.